To keep Claude inside its translations folder, a localization tool rejects any filename containing two dots. A symlink in that folder points elsewhere on the disk, and the check never notices.

With the Claude API's text editor tool (`text_editor_20250728`), `path` is untrusted model output, and every file operation must be confined to a fixed project root. Resolve `path` to its canonical form with the language's built-in path utilities, then reject it if it escapes through `..`, symlinks, absolute paths outside the root, or URL-encoded traversal such as `%2e%2e%2f`. In Python:

```python
from pathlib import Path
from urllib.parse import unquote

root = Path("/srv/translations").resolve()

def safe_path(raw):
    for candidate in (raw, unquote(raw)):
        if not (root / candidate).resolve().is_relative_to(root):
            raise ValueError("path escapes the project root")
    return (root / raw).resolve()
```

Run the check before executing any command. Never call `open()`, `writeFile` or `unlink` directly on the raw `path` value.